**How an agent knows where it left off**

Once raw history is gone, an agent needs a record of which steps are finished and which are half done. In a Claude Cookbook run dated March 20, 2026, that record was in the summary itself: it restated the overall task, labeled phases as done or in progress, and flagged that the second set of four files had been read while the note on them was still unrecorded. The summary came from compaction, the Claude API's `compact_20260112` context edit enabled with the `compact-2026-01-12` beta.